Notion AI Search serves as the federated discovery engine of the Brand Voice plugin, built by Tribe AI for Claude Cowork. According to the plugin's README, one API searches 8+ platforms via connected sources. Google Drive and Slack are treated differently from the plugin's MCP connectors: they are native Claude integrations, so no MCP connector is needed for them. Both points appear among the plugin's key design decisions.